Single sign-on (SSO) for a Claude for Education account is configured by people who hold specific roles on that account: the Primary Owner or an Owner. These roles manage the SSO configuration for the university-sponsored account. A student or other user who has trouble with SSO or with logging in should contact the university's dedicated support channel to troubleshoot the problem.